**Preparing a Mac for Swift code intelligence in Claude Code**

A macOS user who wants Claude Code to have code intelligence for Swift projects needs the Swift toolchain, since the language server comes with it. Running the following command installs Swift:

```bash
brew install swift
```

Installing Xcode from the App Store is the alternative route. Both options supply SourceKit-LSP, the Swift language server behind the swift-lsp plugin in Anthropic's `anthropics/claude-plugins-official` repository, and its `sourcekit-lsp` command should then appear in the PATH.